Amara works in Claude Code all day and has just been asked to build a Model Context Protocol (MCP) server for her company's ticketing API. She would like Claude Code to walk her through the design choices rather than guess at them, and a coworker told her there is a reference set of skills for this.

That set is the `mcp-server-dev` plugin, whose agent skills give a coding assistant domain knowledge about MCP server design. Installing it in Claude Code takes two commands, run in this order:

```bash
/plugin marketplace add anthropics/claude-plugins-official
/plugin install mcp-server-dev
```

The first command adds the `anthropics/claude-plugins-official` marketplace, and the second installs the plugin from it. Amara then has the three skills `build-mcp-server`, `build-mcp-app` and `build-mcpb`, and she can ask Claude Code to help her build the server.